At a branch office behind a slow proxy, administrator Rosa looks after workstations running an older Claude Code release. Developers complain that requests keep expiring, and she wants an ordered list of things to try.

For `Request timed out` with a slow network or proxy on a Claude Code version before v2.1.328, the first step is to raise `API_TIMEOUT_MS` above its default of `600000` milliseconds:

```bash
export API_TIMEOUT_MS=1200000
```

If requests still time out, she should update to v2.1.328 or later and set any variable that the next timeout message names. For machines that she can't update, the fallback is this setting:

```bash
export API_FORCE_IDLE_TIMEOUT=0
```

Running `claude --version` on each workstation tells Rosa which ones fall before v2.1.328.